**Where does the MCP connector's traffic originate, my sandbox or Anthropic?**

*I run a self-hosted sandbox for Claude Managed Agents, so I assumed the connector dials out from my own machines and can hit anything on our subnet.*

It originates on Anthropic's side. In Claude Managed Agents (beta), the MCP connector is the feature that links an agent to a Model Context Protocol (MCP) server, and Anthropic makes that connection. Any server you use through the connector therefore has to expose an HTTP endpoint that Anthropic can reach. That can be a directly reachable endpoint or one exposed through an MCP tunnel. For a server that only your network can reach, the alternative is to make your sandbox worker the MCP client and declare the server's tools as custom tools.